A cache keep-alive, a small request that refreshes a Claude prompt cache entry during idle time, is usually cheaper than the 1-hour TTL (time-to-live) on Claude Fable 5.2, Claude Fable 5.1, Claude Mythos 5.2 and Claude Mythos 5.1. The comparison concerns gaps of 5-60 minutes, with the keep-alive running on the 5-minute TTL. Reads on these models cost 0.025× base input price, so they are nearly free and a miss is much costlier relative to a hit. The exception is traffic whose pauses regularly approach an hour.